Anthropic SDK middleware, the hook for intercepting and modifying the SDK's requests and responses, has stable status on these platforms: the Claude API, Amazon Bedrock, Amazon Bedrock (bedrock-runtime), Claude Platform on AWS, Claude Models on Google Cloud (Anthropic managed), Claude Models on Google Cloud (Google managed), and Microsoft Foundry.